The Anthropic Software Directory Policy sets the rules for software that users discover for Claude through Anthropic's directories, repositories, surfaces, or similar offerings, together called "Directories." Its term "Software" covers Model Context Protocol (MCP) servers, Skill folders, plugins, apps, and other software, containers, or data. Anthropic reviews submissions for safety, security, and compatibility with Anthropic Services and other Software, both at the start and on an ongoing basis. Developers may be required to fix compliance issues to stay included, and Software must keep complying with the requirements, including future changes to them.